Disabling `inline_agents` under `subagents` and disabling `subagents` itself have different reach on a `multiagent_20261001` coordinator in Claude Managed Agents (beta). The first, shown here as a setting path and its value, stops delegation to agents the coordinator defines itself and keeps the roster of listed agents working:

```
subagents.inline_agents: {"type": "disabled"}
```

The second turns the roster off as well:

```
subagents: {"type": "disabled"}
```

An agent with dynamic workflows on also needs `inline_agents` disabled under `workflows`.